Rafael's nightly script exports the change history of his research agent's notes, but it always stops at 20 entries even though the agent has made hundreds of edits.

His script reads only the first page. The Claude API's beta List Memory Versions endpoint (`GET /v1/memory_stores/{memory_store_id}/memory_versions`) returns 20 versions per page by default. A successful 200 response is a JSON object with two fields. `data` is an array of `memory_version` objects, each recording one change to a memory. `next_page` is a cursor string that marks where the following page begins:

```json
"next_page": "page_MjAyNS0wNS0xNFQwMDowMDowMFo="
```

To continue, Rafael repeats the request with that string as the `page` query parameter. The first request omits `page`. His loop ends when `next_page` comes back as `null`, which means there are no more results.